GitHub's `id-token` permission, set to `write`, is required for any GitHub Actions workflow that authenticates to the Claude API through Workload Identity Federation, which exchanges a GitHub identity token for a short-lived Anthropic access token. GitHub issues that identity token only to jobs that explicitly request it. Either the workflow level or the job level can hold the declaration. This example declares it at the workflow level and adds `contents: read`:

```yaml
name: Call Claude
on: push

permissions:
  id-token: write
  contents: read
```